**Egress rules for a team on Claude Platform on AWS**

A team that uses Claude Platform on AWS and filters outgoing traffic should look to AWS IP address ranges for its API requests, not to Anthropic's inbound addresses such as `160.79.104.0/23`. On this platform the requests are sent to a cloud provider endpoint that resolves to AWS addresses. That endpoint is `aws-external-anthropic.{region}.api.aws`, and the team fills in `{region}` with its workspace's AWS region.